**Q: My content is just article text in a string. I understood Claude API citations only work on PDFs, so do I need to convert it first?**

No conversion is needed. Citations, the Claude API feature that has Claude reference specific parts of your source documents, is not limited to PDFs and also works with plain text sources. In Python, structure the document block like this:

```python
{
    "type": "document",
    "source": {
        "type": "text",
        "media_type": "text/plain",
        "data": article_text,
    },
    "title": "earth_article",
    "citations": { "enabled": True }
}
```

The `source` object is what differs from the PDF version: its `type` is `text`, its `media_type` is `text/plain`, and `data` holds your text. The `title` and `citations` fields work the same way as they do for a PDF.